# Is "AI Fluency for Scientists (beta)" the right Claude Academy course for you?

Claude Academy offers "AI Fluency for Scientists (beta)", a structured program that teaches you how to approach your work in an AI-fluent way. Four questions settle whether it fits.

**Are you a working scientist in the life sciences?** That is the intended audience. Bench scientists, computational scientists and clinical scientists are all included.

**Have you used AI before?** The answer does not matter, because the course requires no AI experience.

**Do you have about 3 hours, even in small pieces?** The course has 40 lessons and takes about 3 hours in total. A single lesson lasts 2 to 7 minutes, so it fits into a short gap in the day. Most lessons are hands-on exercises that you carry out in Claude.

**Do you need a credential?** The course offers no completion badge. If a badge is your reason for enrolling, it will not meet that need.

## What you can do by the end

| If you want to... | The course teaches you to... |
|---|---|
| Use AI on sensitive data | Get help analyzing that data without sharing the data itself |
| Verify what an AI tells you | Ask for answers you can check, with the code, assumptions and sources shown |
| Delegate more than single questions | Hand off a whole workflow, then test whether you can trust the result |

A bench biologist who has never opened Claude and wants answers she can verify is a good match: she belongs to the audience, needs no prior experience, and will practice asking for the assumptions and sources behind an answer. Note that the course carries a beta label.